Claude for Enterprise is a migration option for organizations that already use Zero Data Retention (ZDR) for Claude Code through pay-as-you-go API keys. Making the transition gives them administrative features, such as per-user cost controls, the analytics dashboard, server-managed settings and audit logs, while ZDR for Claude Code is maintained. The Anthropic account team coordinates the migration.